An editor at a trade magazine clicks a bookmarked link to a Claude conversation that a staff writer shared with the company in the spring. In place of the research notes, she sees this:

```
Conversation not found. The requested conversation either doesn't exist or you don't have permission to access it.
```

She suspects a mistyped address. Then she remembers that the writer left last month and was removed from the magazine's Claude Team organization.

That removal accounts for it. In a Claude Team or Enterprise organization, remaining members get this message on any shared chat URL after the user who created the chat has been removed. Access to a removed user's chats ends for the remaining members, including chat snapshots that were shared with the organization.